`peer-video-state-change` is the Zoom Video SDK for Web event for another participant's video turning on or off. Its payload holds `action`, either 'Start' or 'Stop', and `userId`. On 'Start' the app attaches the video through the media stream object and appends the returned element to a container; otherwise it detaches the video. The related `user-removed` event calls for `stream.detachVideo(payload.userId)` to clean up after someone leaves.

```javascript
client.on('peer-video-state-change', async (payload) => {
  const { action, userId } = payload;
  if (action === 'Start') {
    const element = await stream.attachVideo(userId, VideoQuality.Video_360P);
    container.appendChild(element);
  } else {
    await stream.detachVideo(userId);
  }
});
```